# How to log finished subagents with the Claude Agent SDK (Python and TypeScript)

A hook in the Claude Agent SDK is a callback function that the SDK runs when an agent event occurs. To find out when a subagent (an agent that the main agent delegates a task to) has finished its work, attach a hook to the `SubagentStop` event. A typical use is printing a short summary per completed subagent.

**1. Write the callback.** The input carries `agent_id`, which is the subagent's ID, `agent_transcript_path`, which is the path of its transcript, and `stop_hook_active`. Because this callback only logs, it returns an empty object.

```python
async def subagent_tracker(input_data, tool_use_id, context):
    print(f"[SUBAGENT] Completed: {input_data['agent_id']}")
    print(f"  Transcript: {input_data['agent_transcript_path']}")
    print(f"  Stop hook active: {input_data.get('stop_hook_active')}")
    return {}
```

In TypeScript the same three fields become accessible after casting the input to `SubagentStopHookInput`, a type exported by `@anthropic-ai/claude-agent-sdk`.

**2. Register it.** A matcher is an optional pattern that filters which events reach a hook, and this tracker works without one:

```python
from claude_agent_sdk import ClaudeAgentOptions, HookMatcher

options = ClaudeAgentOptions(
    hooks={"SubagentStop": [HookMatcher(hooks=[subagent_tracker])]}
)
```

The TypeScript equivalent inside `options` is `hooks: { SubagentStop: [{ hooks: [subagentTracker] }] }`.

**3. Check that it fires.** Ask the agent to hand a small job to a subagent, for instance listing the files in the current directory. Once that subagent is done, the callback prints the `[SUBAGENT] Completed:` lines with the ID and the transcript path.